A data analyst, Emeka, wants his AI application to read table layouts from the company's reporting server as background information. In the server's self-description he finds a pair of empty braces next to one entry and wonders whether that means the server has nothing to offer.

The entry is `"resources": {}` in the `capabilities` object that a Model Context Protocol (MCP) server returns from `server/discover` in protocol version `2026-07-28`:

```json
"capabilities": {
  "resources": {}
}
```

It is a declaration of support. A server advertising it supports the resources primitive and can handle the `resources/list` and `resources/read` methods. Resources are data sources that provide contextual information to AI applications, such as file contents, database records or API responses. Emeka's client calls `resources/list` to see what is available and `resources/read` to retrieve an item, such as a database schema if the server exposes one.